Design and Slides in Claude Desktop on third-party (3P) let a user request a slide deck or a design from Claude. A wireframe is the example of a design that Anthropic's changelog gives. What Claude returns appears as an artifact, and the user can edit it right there, inside the artifact itself.